Dynamic workflows start out enabled for a Claude Managed Agents (beta) agent that uses the `multiagent_20261001` type, so a developer who doesn't want them has to disable them. They are one of two ways for an agent to pass work to other agents, the other being subagents. Consulting an advisor model is a further option. All three are configured in one place on the agent, its `multiagent` field.